At a small design studio, Hana starts long agent tasks and then goes off to other work. She often returns to find the agent has been stuck for an hour, waiting for her to approve one step. She asks the studio's developer for some kind of alert outside the app.

The agent is built on the Claude Agent SDK, where a tool call that needs approval waits until the application's `canUseTool` callback returns a decision. For telling someone that a call is waiting, the SDK offers the `PermissionRequest` hook: it is the way to send external notifications when a tool call is waiting for approval.

The developer registers a `PermissionRequest` hook containing the studio's own notification code and keeps `canUseTool` (`can_use_tool` in Python) for showing the request and returning Hana's allow or deny decision to the SDK.